Before a finance team at a medical-device supplier adds anything to Claude, their IT administrator, Devon, writes up an inventory of every tool it brings. He needs exact names for the credit and portfolio risk product the team requested.

The D&B Finance Analytics listing in the Claude marketplace provides five tools:

```
fa_search_tool
get_company_ownership_tree
get_company_report
list_folders
manage_folder
```

Devon records all five: `fa_search_tool`, `get_company_ownership_tree`, `get_company_report`, `list_folders` and `manage_folder`. They belong to a product that the listing describes as "Commercial credit decisioning and portfolio risk workflows for AI," built on D&B data and analytics. He adds one more line to his inventory, because the listing notes that the product requires a D&B Finance Analytics license.